**Q: Claude sits idle for the whole time my slow export tool runs. Is there a tool runner option that lets it get on with other work?**

The capability you're describing is called async tools, a Messages API feature that lets Claude keep working while a slow tool runs. The Claude SDK tool runner (beta), which automates the tool-calling loop, doesn't support it. Under the runner, Claude waits for the result of each tool, so the pause during your export is expected.

To use async tools, set the runner aside for this workflow and write the loop yourself against the Messages API. The runner remains a fit for workflows where it is acceptable for Claude to wait on every tool.